**`multiagent` block and the advisor in Claude Managed Agents**

The `multiagent` block of an agent in Claude Managed Agents is where you set `advisor`, which gives the agent's model a higher-intelligence model to consult for strategic guidance. Managed Agents provides no `max_uses` or `max_tokens` options for it. The Messages API configures the same beta advisor feature differently: you add a tool of type `advisor_20260301` to the request's `tools`.